**Q: To make our MCP client feel snappier, I was going to prefetch any link a server sends for the user to open, and show a short friendly label in place of the long address. Any problem with that?**

Both ideas conflict with how URL mode elicitation works in the Model Context Protocol (MCP). URL mode is the kind of elicitation in which a server provides a URL for the user to open, for flows such as credential entry or third-party OAuth authorization.

Clients show the full URL, so a label alone isn't enough. They also gather the user's explicit consent before opening it, and they never fetch the URL automatically, which rules out prefetching. The order for your client is to display the complete address, wait for the user to agree, and only then open it.